**`data_type`, `timescale` and `duration` in a `data_retention_periods` update**

These three fields describe one retention period in the `current_value` of a `data_retention_periods` update, which belongs to a `claude_organization_settings_updated` activity in the Compliance API feed (`GET /v1/compliance/activities`). `data_type` takes one of five values: `"all"`, `"artifact_private"`, `"artifact_shared"`, `"chat"` or `"project"`. `timescale` takes one of three: `"day"`, `"indefinite"` or `"month"`. `duration` is a number with a minimum of -2147483648 and a maximum of 2147483647.

```json
{ "data_type": "artifact_shared", "duration": 6, "timescale": "month" }
```